The sales team at a bicycle distributor complains that a Claude project they used last week has vanished for everyone except Dana, who created it. Olu, the administrator, suspects that someone changed who can see it.

He checks the Claude Compliance API feed, `GET /v1/compliance/activities`, for `claude_project_sharing_updated`, which records that a Claude project's sharing settings were updated. Its `audience` array describes who the project is shared with. An entry with `type` `"public"` means a public audience, and an entry with `type` `"organization"` means that members of the owning organization can see the project. Olu finds this, with other fields omitted:

```json
{
  "type": "claude_project_sharing_updated",
  "claude_project_id": "claude_proj_01Ab...",
  "audience": []
}
```

An empty `audience` means that only the user who created the project can see it, which matches the team's symptom.